**Letter to a new platform engineer: our Claude rate limit chores**

Welcome aboard. You will own the tooling around our Claude API rate limits, and most of it rests on Anthropic's Rate Limits API, so here is how it fits our work.

Open the Rate limits page in the Claude Console first. What you see there is the information that the API returns, for the organization and for its workspaces. The API also writes at the workspace level: our provisioning automation sets a workspace's limits and clears them in code, so please don't edit them in the Console.

Your first standing duty is the proxy. It holds no limit values of its own, because Anthropic can adjust them and a copied number would drift. It reads current limits at startup and again on a schedule. Reject any change that pastes a limit in as a constant.

Your second duty is answering product teams who ask how much room is left. The Rate Limits API gives only half of the answer, the configured limits. Pull past usage from the Usage and Cost Analytics API and compare the two.

You mentioned wanting to practice on your own account. The Rate Limits API is part of the Admin API, and an individual Claude Console account can't create an Admin API key. You would first have to set up an organization on the Organization settings page at `platform.claude.com/settings/organization`. An organization on the claude.ai Team plan won't help either, as the Admin API isn't available to it. For company work none of that setup is needed, because we have a Claude Console organization and use the Admin API with it.